`api-cache-and-freshness` belongs to the API Connections - Automations.app plugin, made by Automations.app for the Claude marketplace. The skill designs four parts of how API report data is kept and renewed: scoped caching of API reports, fresh retrieval, labeling of stale results, and invalidation. All four are to be designed without cross-account leaks.